`list`, `get` and `set` are `ant profile` subcommands in the `ant` CLI for the Claude API. Each one works directly on profile state, a profile being a named, stored sign-in.

```bash
ant profile list
ant profile get --profile other-ws
ant profile set workspace_id wrkspc_01... --profile other-ws
```

The first shows the profiles, the second inspects `other-ws`, and the third records a new workspace for it. That third command leaves previously issued credentials as they were, so the token matches the new workspace only after `ant auth login` runs again under `other-ws`.